An association's membership coordinator wants a script that shows who already holds a pass to the annual summit and then issues passes to newly joined members. Two operations in the Zoom Events API cover this, and both use the same event-level path. The Zoom plugin, a partner-built Claude plugin in Anthropic's knowledge-work-plugins repository, records them in its Events reference:

```
GET  /zoom_events/events/{eventId}/tickets   getTickets
POST /zoom_events/events/{eventId}/tickets   createTickets
```

A GET request lists the event's tickets, and a POST request creates tickets. The names on the right are operation IDs, the identifiers each operation carries in Zoom's OpenAPI document. The script substitutes the summit's ID for `{eventId}` and prefixes the base URL `https://api.zoom.us/v2`. Required scopes are set per operation and are listed on the API Hub operation page.